**`StartRawRecording()` and video subscription in the Zoom Meeting SDK for Windows**

`StartRawRecording()` starts raw recording in a Zoom Meeting SDK app, and it has to come before any video subscription. The Windows reference in the partner-built Zoom plugin (anthropics/knowledge-work-plugins) places it second in a four-step fix for failed subscriptions. First, the app confirms that the meeting status is `MEETING_STATUS_INMEETING`, which means it is in the meeting. It then calls `StartRawRecording()`, checks recording permission with `CanStartRecording()`, and subscribes only once recording has started. The reference names two causes for the failure: not being in a meeting, or having no recording permission.